**My tool returns a string. Can `content` just be that string?**

*Hey folks! My test-runner tool for Claude Managed Agents produces one line of text. In TypeScript I was going to write `content: "All 42 tests passed."` and move on.*

Wrap it first. On a `user.custom_tool_result` event, which delivers a custom tool's output to the session, `content` is an array of content blocks. Your line becomes the `text` of a block whose `type` is `"text"`:

```typescript
await client.beta.sessions.events.send(session.id, {
  events: [{
    type: "user.custom_tool_result",
    custom_tool_use_id: "sevt_abc123",
    content: [{ type: "text", text: "All 42 tests passed." }],
  }],
});
```

The array sits beside `custom_tool_use_id`, which names the call being answered. In a live loop, that value is the `id` of the `agent.custom_tool_use` event you received.